**We want an AI agent reviewing pull requests for security problems. Should we make it block merges everywhere on day one?**

Anthropic suggests phasing it in. The fifth project in its post "Seven security projects for defenders to start now" (December 18, 2026) is a mandatory agent security review on every pull request, including those written by other agents, and covering infrastructure as code and pipeline configuration. To get there, run the review in advisory mode on a few repositories and tune it until developers trust the findings. Then make it a required check with a logged path for exceptions. As a first step, take the last 10 vulnerabilities found in your own code and run an agent's review against the pull requests that introduced them. The number it catches shows how much of that work a required review could have prevented.